**Auto mode classifier in Claude Code: live credentials and Claude in Chrome**

The auto mode classifier is the model that reviews Claude's actions when Claude Code runs in the `auto` permission mode. By default it blocks printing a live credential or token into the transcript or into a file. It applies a default block to browser work too: Claude in Chrome actions that could send page content, cookies, or credentials off-origin are not allowed to run.